**Q: One of our experimental agents is hungry, and I'm worried it'll eat the whole monthly API credit from our Claude plan. How do I fence it off?**

Put that project in its own workspace in the Claude Console and set that workspace's spend limit. The concern is reasonable: API credits included with a Claude Max, Ultra, or Team plan form one shared balance. All usage of the covered products in the linked Console organization (the Claude API, Claude Managed Agents, the Claude Agent SDK, and the playground) draws from that same pool. A dedicated workspace with a spend limit is the way to cap how much one project can spend.